**Timeline: Claude-powered artifacts in July 2025**

Anthropic's article "Build and share AI-powered apps with Claude" carries three dates. It concerns Claude-powered artifacts, which are artifacts created by Claude that call Claude through an API and so work as AI apps.

**July 17, 2025.** An update note with this date announces that users can upload PDFs, images, and more into their artifact.

**July 25, 2025.** This is the date on the article itself. In it, Anthropic introduced building, hosting, and sharing interactive AI-powered apps directly in the Claude app, so that developers could iterate faster on AI apps without worrying about how complex or costly it is to scale for a growing audience. The article said that the capability was available in beta to users on four plans:

- Free
- Pro
- Max
- Ultra

It also named three limitations that were current at the time:

- Artifacts could make no external API calls, a point that Anthropic worded as "No external API calls (yet)".
- Artifacts had no persistent storage.
- Artifacts were limited to a text-based completion API.

**July 31, 2025.** A second update note extended availability to two more plans. It reads: "Now available on Team and Enterprise plans." With that note, the article named six plans in total: the four beta plans listed above, plus Team and Enterprise.